One access rule covers both the testing and the live workspace of a construction firm's daily site-log assistant. The developer needs to say which one each sign-in is for, from the deployed service, from a raw HTTP script and from her terminal.

Workload Identity Federation (WIF) on Claude Platform scopes each minted token to a workspace, and a federation rule that covers several needs the `wrkspc_...` ID. The deployed service, which uses the Anthropic SDK, sets `ANTHROPIC_WORKSPACE_ID`. The script adds the `workspace_id` field to its `POST /v1/oauth/token` body:

```json
{
  "grant_type": "urn:ietf:params:oauth:grant-type:jwt-bearer",
  "assertion": "<JWT>",
  "federation_rule_id": "fdrl_...",
  "organization_id": "<organization UUID>",
  "workspace_id": "wrkspc_..."
}
```

The `ant` CLI takes a different route: set `workspace_id` in a federation profile, then set `ANTHROPIC_PROFILE` to that profile's name.